**Questions and Answers: Cyera on the Claude Marketplace**

*What does Cyera say it is building?*
In its Claude Marketplace listing, Cyera calls its work "the trust layer powering enterprise AI transformation." The listing explains the phrase through its use: teams rely on it to set exactly which data their AI is able to reach, and then to govern what happens next.

*Which agents does Cyera claim to keep track of?*
Cyera says it covers all sanctioned and shadow agents. The capability appears under the heading "Eliminate the Visibility Blindspot," and it takes the form of an inventory of those agents.

*Is that inventory a one-time snapshot?*
No. Cyera describes the inventory as continuous and real-time.

*What does the inventory record besides the agents themselves?*
According to Cyera, it maps three things about the agents: their dependencies, their tools and their data connections.

*Where can Cyera be purchased?*
Cyera is available through the Claude Marketplace.

*Can an existing agreement with Anthropic count toward it?*
Yes. A customer that already holds an Anthropic commitment can apply that commitment to buying Cyera through the marketplace. The listing also directs organizations to contact the team in order to find the path that suits them.